**Four checks a request passes before a Claude Tag entry applies**

A request has to fit on host, port, HTTP method and path together before an allow or block entry in a Claude Tag Bundle applies to it. Missing on any one means no match, while a single fitting item is enough within each criterion. The Claude Tag API (beta, Claude Enterprise only) holds these criteria as the lists `hosts`, `ports`, `methods` and `path_patterns` in the entry's `match` object. Only `hosts` must be supplied, since it alone lacks a default. To take the path out of consideration, send `path_patterns` as `null`.